**Relativity plugin: client and matter tools**

Relativity, the Claude marketplace plugin for RelativityOne, handles clients and matters with six tools. Three of them concern clients and three concern matters, and each trio has a list tool, a create tool and an edit tool:

```
relone_list_clients
relone_create_client
relone_edit_client
relone_list_matters
relone_create_matter
relone_edit_matter
```

Standing up matters is one of the tasks that the plugin's listing names for RelativityOne.